**Photos in the chat block a manual from loading**

A technician using an HVAC field-service assistant uploads several photos of a unit and a wiring PDF, then shares a link to the manufacturer's service manual. The retrieval fails:

```json
{
  "type": "web_fetch_tool_result",
  "tool_use_id": "srvtoolu_a93jad",
  "content": {
    "type": "web_fetch_tool_result_error",
    "error_code": "content_too_large"
  }
}
```

Claude's web fetch tool returns this code when a fetched PDF would push the request past the PDF page or size limits of the Claude API. The manual is not measured alone, because PDFs and images already in the conversation count toward the same limits. Removing the earlier photos or the wiring PDF from the messages and trying again can let the fetch go through. The error arrives inside a 200 response, so the app has to inspect the body. Lowering `max_content_tokens` does not shorten the manual, since that parameter applies only to text.